An orchestra's developer built a rehearsal-booking tool for Claude and expected the secure link into the office network to log in to the tool on users' behalf. The server therefore has no sign-in of its own.

An MCP tunnel in Claude Enterprise carries requests from Anthropic to MCP (Model Context Protocol) servers in an organization's network, but it doesn't authenticate to those servers. Sign-in is each server's job. The developer should require OAuth on the booking server, and on every other MCP server behind the tunnel, following the MCP authorization specification at https://modelcontextprotocol.io/specification/2025-11-25/basic/authorization.

OAuth is the layer that prevents unauthorized use of MCP tools by traffic that has already reached the server. One more check follows: the developer should find out whether OAuth sign-in through the tunnel has to be set up as well.